**Asked during a code review:** One branch of our agent uses `computer_toolset_20260801` and another uses `computer_20251124`, both with Claude Sonnet 5. Surely one of these is a mistake?

**Answer:** Neither identifier is wrong for that model. Claude Sonnet 5 supports computer use in two ways:

- `computer_toolset_20260801`, which is a toolset
- `computer_20251124`, which is a tool version

Both branches therefore point at something Claude Sonnet 5 supports. Watch out for a similar-looking third name, `browser_toolset_20260801`. That one is the browser use tool for tasks inside webpages, which Claude Sonnet 5 also supports, but it is a separate tool and not one of the two computer use options.